**Getting a public link for a chat artifact and finding it later**

To send other people a legacy artifact from a Claude chat, and also be able to locate it outside that chat, one action is enough on Free, Pro, Max, or Ultra plans. It produces a public link that you copy and pass along, and it places the artifact in Artifacts or your library at claude.ai/artifacts. With the artifact open, the button to click is "Publish."